**Estimating token use before enabling the setting**

Two effects belong in a token estimate for a Claude Managed Agents (beta) session whose agent keeps working while calls run. First, each model request carries extra input tokens for the definitions of two tools that the server supplies, one for starting scripts and one for waiting. Second, whenever a script produces output, another model request can follow so that the agent can read it. Both come with turning on `async_tools`, which can't be changed after the session is created.